A Salesforce administrator at a distribution firm has spent months deciding who may view and edit which records. When a manager proposes letting staff work with those records through Claude, he has two questions. Will people gain access they don't have today, and will every advertised capability show up for them?

For the Salesforce in Claude plugin, the answer to the first question is that everything works within the user's existing Salesforce permissions. Each person signs in with their own Salesforce account, and the permissions already in place continue to apply. The second question depends on licensing: the plugin's prebuilt skills are available according to the Salesforce licenses held. Before promising the manager a particular skill, the administrator should therefore look at which Salesforce licenses the firm has.